**Q: My understanding is that MCP just hands me tool definitions for Claude, and I still write and run the functions on my own server. Correct?**

That's only half of it. Model Context Protocol (MCP) moves both tool definitions and tool execution from your server to MCP Servers. Consider a `get_repos` tool for GitHub. Without MCP, its schema and its function both sit on your server. With MCP, the schema and the function both live in a GitHub MCP Server, and that tool is what calls GitHub. Your server becomes an MCP Client that connects to the MCP Server and exchanges messages with Claude, so you don't write the function behind that tool.